Subscribing to a participant's video in a Windows Zoom Video SDK app starts from the user object for that participant. The app navigates from the user to the user's video canvas and subscribes there, passing three arguments: `hwnd`, `aspect` and `resolution`. As the Zoom plugin's video-sdk skill (in Anthropic's knowledge-work-plugins repository) shows, the accessor is `GetVideoCanvas()` and the subscription method is `subscribeWithView`.

```cpp
IZoomVideoSDKCanvas* canvas = user->GetVideoCanvas();
canvas->subscribeWithView(hwnd, aspect, resolution);
```